**An example of an Anthropic consumer subscription**

Anthropic sells subscriptions to its consumer services, and the Consumer Terms of Service address how users pay for and manage them when the purchase was made through an app. Anthropic's summary of the changes that took effect on May 1, 2024 cited one consumer service by name. That service was Claude Pro, which places a Claude Pro subscription under the Consumer Terms of Service.